**Q: Issues we were still keeping an eye on tend to vanish between rotations. How do I stop that when Claude Cowork writes the handoff?**

Put the previous rotation's brief in the working folder, the folder you point Claude Cowork at for the handoff. For example, when Cowork writes the brief for week 17, keep `handoff-2026-W16.md` in the `Platform / Oncall / 2026-W17` folder next to your template and runbook index. The earlier version gives Cowork context about what was unfinished. Anything you marked "monitoring" last rotation then carries forward into the new brief instead of getting dropped at the changeover.